An agent can keep reading altered memory content after something in the sandbox, such as a `bash` command, modifies a local file. The worker makes no move to put the original back, so subsequent tool calls see the modification while it serves the session. A replacement arrives at the next sync if the hosted store receives a new version of that file meanwhile. This is how self-hosted Claude Managed Agents workers (beta) treat changed files in a memory store attached as `read_only`.